Support for citations, the Claude feature that returns the document passages behind each claim, covers all active Claude models, and the feature's status is stable. It is offered as stable on the Claude API, Amazon Bedrock, Amazon Bedrock (bedrock-runtime), Claude Platform on AWS, Claude Models on Google Cloud in both the Anthropic managed and Google managed forms, and Microsoft Foundry. Supported models include `claude-opus-5-6`, `claude-sonnet-5-6`, `claude-haiku-5-5` and `claude-fable-5-2`.